**I'm new to multi-site studies. How much do I need to say about safety lab tests when following the clinical trial protocol template in anthropics/healthcare?**

Section 8.2 of the template in the clinical-trial-protocol skill covers this under biological specimen collection and laboratory evaluations. List the specific test components, along with the estimated volume and type of specimens needed for each test. Then specify laboratory methods that allow appropriate longitudinal and cross-sectional comparison. The template offers two examples: a consistent laboratory method throughout the study, and a single, central laboratory for multi-site studies. A trial may use more than one laboratory, in which case the protocol specifies which evaluations each laboratory will do.